**Q: I noticed `claude-lock.json` is ignored in the claude-quickstarts repo. So it's a file I should keep out of version control when I build my own Linear bot from the example?**

No, the advice for your own project is the opposite. `claude-lock.json` is the file that `ant apply` writes to record the IDs of the agent and environment it creates. The anthropics/claude-quickstarts repository ignores it for a reason particular to that repository: every reader creates their own resources. The README of the Linear × Claude Managed Agents quickstart says, "In a project of your own, commit it." The bridge reads its agent and environment IDs from that lockfile, and a bare `ant apply` reconciles every file the lockfile tracks.